Joining a meeting through Zoom's Meeting SDK Web Client View takes four pieces of information: a backend-issued SDK JWT, the meeting or webinar number, a display name and the meeting password. The Zoom plugin's Client View skill flags two details. In v5.0 and later the JWT has to carry the appKey prefix, and the password key has a capital W. The values are passed to `ZoomMtg.join()` as `signature`, `meetingNumber` (string or number), `userName` and `passWord`.

```javascript
ZoomMtg.join({
  signature: signature,
  meetingNumber: meetingNumber,
  userName: userName,
  passWord: passWord
});
```